`client.messages.create` in the Anthropic TypeScript SDK accepts request options as a second argument, and an OpenTelemetry conversation ID for that one call goes there. The first argument stays the object with `model`, `max_tokens` and `messages`. The second is `{ openTelemetry: { conversationId: "conv_42" } }`, which tags the call with the ID `conv_42`.

```typescript
const message = await client.messages.create(
  {
    model: "claude-opus-5-6",
    max_tokens: 1024,
    messages: [{ role: "user", content: "Hello, Claude" }],
  },
  { openTelemetry: { conversationId: "conv_42" } },
);
```